**Q: Our organization has HIPAA enabled and a BAA with Anthropic. Since the self-hosted Agent Proxy runs in our own network, we should be fine to use it?**

No. Running in your network doesn't make it available. The self-hosted Agent Proxy for Claude Code's self-hosted environments, currently in public beta, isn't available to organizations with HIPAA enabled, customer-managed encryption keys (CMEK), or FERPA settings. Claude for Teachers organizations have FERPA settings, so they are excluded too. Agreements don't extend to it either: Zero Data Retention, BAA, and CMEK agreements don't cover the self-hosted Agent Proxy, and some data from sessions' requests does reach Anthropic. The availability limits of self-hosted environments apply as well, including for Zero Data Retention.